Idle session compaction is something Claude Code can do on the one-hour prompt cache, the cache lifetime that applies on a subscription. When an idle session holds about 200K tokens or more, Claude Code can compact it, meaning the history is summarized and you continue from that summary. It isn't the cheapest option in every case: if you don't need the history at all, a fresh session still costs less.